At a logistics company, Marek manages Linux servers where home directories have small quotas and are mounted so that nothing in them can be run as a program. Developers are asking to point Claude at their projects on these servers.

They want SSH remote sessions in Claude Desktop, which place a remote server and the Claude Code engine in the SSH user's home directory. That directory needs about 1 GB of disk space that the user can both write to and run programs from, so Marek should check the quotas against that figure. His `noexec` mounts are the second obstacle: a `noexec` mount doesn't work unless he preinstalls the programs, which is an option on a Linux host.